**`"deny"` and `RuntimeError`: the fail-closed defaults (Python)**

`"deny"` is the result that the Python reference client for Claude Managed Agents async tools sends when `approve(call)`, the developer's decision function, raises an exception. That function should also deny when nobody is attending. `RuntimeError` covers a different gap: a custom tool call whose `evaluated_permission` is none of `ask`, `allow` or `deny` stops the client and is never run.

```python
try:
    with approval_lock:
        result = "allow" if approve(call) else "deny"
except Exception:
    result = "deny"

# in the handler, after the ask and allow branches
raise RuntimeError(f"Not running {event.id}: its permission is {event.evaluated_permission}")
```